# Decision Guide: Fix It Once or Make It Stick in Claude Code

When Claude Code does something other than what you wanted, or you keep typing the same request, the remedy depends on how long the change should last.

**Only this task is off course.** Send a follow-up prompt. For a wrong approach, state the constraint that was broken: `that is not right: the function signature needs to stay backward-compatible. try a different approach`. For too many edits, say what stays: `that is too much. keep only the changes to the validation logic in src/forms/ and undo your other edits`.

**The same mistake keeps returning.** Turn the correction into a rule in CLAUDE.md, the file that records conventions so every session starts with them:

```text
you keep using default exports when this project uses named exports. add a rule to CLAUDE.md so this stops happening
```

**You always want one answer format.** Naming a format, length, or audience in a prompt shapes that explanation. An output style makes a format the default for every response.

**You repeat the same task.** Ask for a skill, which teammates can run as a `/command`:

```text
create a /precommit skill for this project that runs the linter and tests, then drafts a commit message
```

**An action should follow every edit of some kind.** Ask for a hook: `write a hook that runs prettier after every edit to a .ts or .tsx file`.

**Claude needs to read from another tool.** Ask for an MCP connection: `connect our error tracker via MCP so you can read its stack traces directly`.

**You are unsure what deserves keeping.** End with `summarize what we did this session and suggest what to add to CLAUDE.md`.